**Can we retrieve transcripts of Claude Code sessions that ran on someone's laptop?**

*We're on Claude Enterprise. Curious whether this extends to the other Claude apps too.*

The Compliance API's local session endpoints do this. A local session is one on a user's machine, and its transcript is captured while the user is signed in with their Claude Enterprise account. The endpoints cover sessions in:

- Cowork
- Claude Code
- Claude Science
- Claude for Microsoft 365
- The Claude add-ins for Google Docs, Google Sheets, and Google Slides
- Claude in Chrome

Like the other content endpoints, they serve Claude Enterprise data only, and calling them requires a Compliance Access Key carrying the relevant scope.